**What does the `jsonschema:"..."` tag on a Go struct do in Claude tool examples?**

It supplies the information from which the tool's schema is generated. With the beta tool runner in Anthropic's Go SDK, you describe a tool's input as a struct, add `jsonschema` tags, and the schema is produced automatically:

```go
type GetWeatherInput struct {
    City string `json:"city" jsonschema:"required,description=The city name"`
}
```

This tag marks the field as required and gives it a description. Pass a handler that takes `GetWeatherInput` to `toolrunner.NewBetaToolFromJSONSchema`, along with the tool's name and description, and you get back a tool and an error to check. The package is `github.com/anthropics/anthropic-sdk-go/v2/toolrunner`.

A manual loop works differently: `ToolParam.InputSchema` uses a map, and no struct tags are needed.